**How is a 403 from the Claude API different from a 401? My Claude Agent SDK app hit one while picking up an older conversation.**

A 401 points to a problem with the credential itself. HTTP 403 `permission_error` means your API key doesn't have permission to use the resource you specified. The usual first step is to open the Claude Console and review your organization's access and your workspace settings.

Your situation suggests a second possibility. In both the Claude Agent SDK and Claude Code, continuing a conversation from another organization can trigger a 403. Find out whether that older conversation came from a different organization than the one you're using now.